The `compaction` argument of `client.beta.messages.create`, combined with the `compact-2026-09-04` beta, asks for a summary of a multi-turn Claude conversation on Amazon Bedrock's `bedrock-runtime` endpoint. The feature is called compaction on demand.

```python
from anthropic import AnthropicBedrock

client = AnthropicBedrock(aws_region="us-west-2")

response = client.beta.messages.create(
    model="global.anthropic.claude-opus-4-6-v1",
    max_tokens=16000,
    betas=["compact-2026-09-04"],
    messages=[
        {"role": "user", "content": "List the tables for a library app."},
        {"role": "assistant", "content": "Book, Member, and Loan."},
        {"role": "user", "content": "Now suggest columns for Loan."},
    ],
    compaction={"type": "summarize"},
)
print(response.stop_reason)
```

Run it on the last major Python SDK version before API version `2026-10-21`, installed with `pip install -U "anthropic[bedrock]<2"`.